A surveyor uploads the wrong drone flight and tells a mapping assistant, "Cancel that stitching job." The app has its own `cancel_job` tool that takes a job ID, but the conversation never mentioned one: the stitching tool had replied only "Working on it."

With async tools on the Claude Messages API, the application answers a slow call right away with a running result, a `tool_result` block whose `status` is `"running"`. If another of the application's tools accepts a job ID, Claude needs that ID, so it belongs in the running result's `content`:

```json
{
  "type": "tool_result",
  "tool_use_id": "toolu_01",
  "status": "running",
  "content": "Stitching job map-931 is still running."
}
```

Now `claude-opus-5-6` has `map-931` available to pass to `cancel_job`. The cancel tool is the application's own custom tool, and the application runs the work and tracks running calls. Keep this first result short.